**Q: I assumed RUNBOOK.md in the Zoom plugin's Meeting SDK Web Client View folder is a mandatory part of the skill. Is it?**

It isn't. The Meeting SDK Web Client View 5-Minute Preflight Runbook, part of the Zoom plugin in Anthropic's knowledge-work-plugins repository, calls itself "an operational convention (recommended), not a required skill file." The entrypoint of the skill is `SKILL.md`.

The runbook also carries a caution about the names it relies on. SDK and API names can drift from one version to another, so it says to validate the current names against the docs or raw docs before a release. For Client View, the raw copies it points to include `raw-docs/developers.zoom.us/docs/meeting-sdk/web/client-view/`.